An event-ticketing site has a settings form where logged-in buyers connect their Claude account. The handler currently answers the `POST` with a 307 redirect, and the site's Content Security Policy restricts where forms may go.

Both settings need attention for Sign in with Claude (beta), where adding Claude to an existing account starts from a `POST` form.

Change the redirect status to 302 or 303. A 307 sends the form's contents on to the next destination, and this form carries the account's ID and is covered by a session-tied CSRF (cross-site request forgery) token.

Next, look at the policy. If it has a `form-action` directive, as this site's does, add `https://auth.claude.com` to that directive. The change applies only to policies that contain `form-action`.